**Q: I keep tweaking my prompts and judging them by gut feeling. Is there a part of the Claude Academy course on Vertex AI that teaches how to actually measure whether a prompt got better?**

Look at "Prompt evaluation", the second section of the Claude Academy course "Claude with Google Cloud's Vertex AI". After an opening lesson with the same title, it walks through a typical eval workflow ("eval" is short for evaluation), then generating test datasets, then running the eval. Grading gets two separate lessons, one on model based grading and one on code based grading. The section finishes with a quiz on prompt evaluation, and it comes directly before the section on prompt engineering techniques.